**`example-run/as-tool/`**

The folder `example-run/as-tool/` in the support-desk example of Anthropic's `anthropics/single-agent-loop-kit` records a second run of the runbook. It was made a day after the 2026-10-08 run and used seventeen eval tasks. The run took a fresh baseline and then tested a change in which the `diagnostics` subagent is called as a tool. The folder carries its own `README.md`.